For decades, a schoolteacher has held on to the same investments, and they have risen in value since she bought them. Her advisor, Hannah, thinks a different strategy now suits her better, but the teacher worries about the tax consequences of changing anything.

Appreciated or legacy holdings like these are among the cases for which the Claude marketplace listing of J.P. Morgan Asset Management (55ip) suggests its connector. The listing describes assessing how a portfolio with embedded gains, the appreciation contained in its existing holdings, may transition toward a new strategy while managing potential tax consequences.

Hannah can use it because she is an existing 55ip client, the only group the capability is for. She generates a personalized Tax Transition Proposal for the teacher's portfolio and uses it to evaluate alternatives. The connector generates proposals only, so this assessment creates no transactions in the long-held positions.